CI jobs that keep dying at the same time on the clock may be colliding with a scheduled task. Where a cleanup or image garbage-collection cron runs at that moment, the likely explanation is that it kills live jobs or starves them, and the response is to check the cron's schedule against the failures and propose moving it. This pattern is flagged unverified in the correlation table where it appears, part of the fictional runner-infra triage reference in Anthropic's anthropics/oncall-kit.